**How does my RTMS app check that an incoming Zoom event is properly signed? I've seen two different variable names floating around and can't tell which one is meant.**

Either name is accepted in the RTMS reference of the partner-built Zoom plugin for Claude (anthropics/knowledge-work-plugins), which lists them in a single row as `ZOOM_SECRET_TOKEN` or `WEBHOOK_SECRET_TOKEN`. The token is used for event signature verification, and the reference marks it as required when you are validating events. You find the value in Zoom Marketplace by going to Event Subscriptions -> Secret Token.